Slack issued the escape-room booking bot an app ID and an app secret as a pair, so its developer keeps them together everywhere. Storing them for an agent, he types the ID into the renewal settings and finds that autocomplete offers no matching field for the secret.

The Go SDK for Claude Managed Agents splits the pair across two depths of an MCP OAuth vault credential. `ClientID` is a direct field of `Refresh`. The secret sits one level down, inside the `TokenEndpointAuth` union:

```go
Refresh: anthropic.BetaManagedAgentsMCPOAuthRefreshParams{
    TokenEndpoint: "https://slack.com/api/oauth.v2.access",
    ClientID:      "1234567890.0987654321",
    RefreshToken:  "xoxe-1-...",
    TokenEndpointAuth: anthropic.BetaManagedAgentsMCPOAuthRefreshParamsTokenEndpointAuthUnion{
        OfClientSecretPost: &anthropic.BetaManagedAgentsTokenEndpointAuthPostParam{
            ClientSecret: "abc123...",
        },
    },
},
```

The `OfClientSecretPost` variant is a pointer to `BetaManagedAgentsTokenEndpointAuthPostParam`, whose `ClientSecret` is a plain string. This `Refresh` block belongs to the params for `client.Beta.Vaults.Credentials.New`.